Elena, an IT administrator, switched off Claude Code's background chatter last week so that it would talk only to the company's LLM gateway, the proxy in front of the model provider. Her logs still show attempts to reach `api.anthropic.com`, a host her network blocks, and she assumes the switch didn't take effect.

`CLAUDE_CODE_DISABLE_NONESSENTIAL_TRAFFIC=1` leaves two kinds of request on, each with its own control. The first is the WebFetch tool's domain safety check, which the variable doesn't affect and which still calls `api.anthropic.com`. Because her network blocks that host, Elena turns the check off separately with `skipWebFetchPreflight: true` in settings.

The second is the official plugin marketplace. Claude Code still adds it the first time someone starts an interactive terminal session, and stopping that requires the separate control for plugin marketplace requests.